**Q: We have a Python backend and a TypeScript service, both about to call Claude in Microsoft Foundry. Is there a special Foundry package for each?**

Only for TypeScript. Python uses the standard `anthropic` package, while TypeScript has a dedicated one, `@anthropic-ai/foundry-sdk`. Each language also needs its Azure Identity library if you authenticate with Microsoft Entra ID.

Python:

```bash
pip install -U "anthropic"

# For Entra ID authentication
pip install azure-identity
```

TypeScript:

```bash
npm install @anthropic-ai/foundry-sdk

# For Entra ID authentication
npm install @azure/identity
```

Watch the spelling of the identity library, because it differs between the two: `azure-identity` with pip and `@azure/identity` with npm. The second command in each block is there only for Entra ID authentication.